# Four misconceptions about Claude Managed Agents

Developers new to Claude Managed Agents (beta) sometimes build machinery that the platform already supplies. In what follows, a session is one run of a stored agent configuration.

**"I have to poll to learn that a session changed state."**
Webhooks remove the need. Register an endpoint in the Console, and state changes are delivered to it. Check each delivery with HMAC verification. The payload is thin, so treat it as a signal and fetch the details afterward.

**"I need my own scheduler for a weekly job."**
Scheduled deployments run an agent on a recurring cron schedule. The feature has two parts, deployments and deployment runs, and it includes pause and auto-pause. Deployment budgets put a spend cap on them.

**"The agent must sit idle while a slow tool call finishes."**
That is avoidable if `async_tools` is set at session creation. The agent then carries on working and replying to messages while slow calls are in flight. Your client's job is to answer each call as its event arrives.

**"Tools can only execute in a container that Anthropic provisions."**
A self-hosted sandbox moves tool execution into your own infrastructure or VPC. The configuration is:

```
config:{type:"self_hosted"}
```

You also supply `ANTHROPIC_ENVIRONMENT_KEY` and start a worker, either from the SDK with `EnvironmentWorker.run()` or from the `ant` CLI:

```
ant beta:worker poll
```

Two features behave differently there. Memory stores, which carry information across sessions, work through a local copy that the SDK worker syncs. A vault's `environment_variable` credential doesn't fit self-hosted sandboxes, so a custom tool holds the secret host-side instead.